**Bulk meeting creation and Zoom's 100-per-day cap**

Zoom allows each user 100 meeting creates or updates per day, so a bulk job can exhaust a single host. Cycling through a list of hosts spreads the load, with an index that wraps around the array:

```javascript
const host = hosts[hostIndex % hosts.length];
await zoom.request('POST', `/users/${host}/meetings`, meeting);
```

After every request the loop increments `hostIndex` and sleeps 100 ms so that calls do not arrive in a per-second burst. The partner-built Zoom plugin's rate-limiting guide (anthropics/knowledge-work-plugins) gives this as best practice 4, "Distribute Bulk Creates Across Users".